**A moving quote that fails at both steps**

Before quoting a price, a moving company's assistant must call either a distance tool or a truck size tool, so the developer requires a call with `tool_choice: {"type": "any"}`. The back end also measures each prompt's size before sending it. After a model switch, the measurement and the real request both fail with a 400 `invalid_request_error`:

```text
tool_choice: type "tool" and "any" are not supported for this model.
```

Requiring a tool call is known as forced tool use, and some Claude models don't support it. They reject `{"type": "any"}` as well as `{"type": "tool", "name": "..."}`, so naming one tool won't help. The Claude API applies the same rejection on the token counting endpoint, which explains the double failure. These models accept `auto`, the default, and `none`. Both requests need the change:

```json
{"tool_choice": {"type": "auto"}}
```